# How to Work Through the Decision Tree Navigation Workflow

Decision Tree Navigation is Skill 5 of the scientific-problem-selection skill in Anthropic's bio-research plugin. It uses numbered levels for kinds of work: Level 1 is hands-on execution, Level 2 is strategic evaluation of the project, Level 3 looks at the wider field and Level 4 looks at the researcher's career. Its workflow has three phases.

## Phase 1: Map the decision tree

Identify four things about your project:

1. **Initial plan:** the path you intended to follow.
2. **Branch points:** the places where alternative paths might emerge.
3. **Decision criteria:** what determines which branch you take.
4. **New information:** anything that could change the landscape.

## Phase 2: Establish a rhythm

Set a regular pattern for switching levels. The recommended schedule puts Level 1 work, meaning experiments, coding and analysis, into every day. Once a week, spend 1-2 hours on Level 2 evaluation, ideally on Friday afternoon. Each month, do a Level 3 field review by reading new papers and attending seminars. Every quarter, hold a Level 4 career check-in with a mentor.

## Phase 3: Handle decision points

When you reach a major branch point, apply the five-step framework:

1. Acknowledge the point where you are stuck.
2. Step up to Level 2 and evaluate the situation with fresh eyes.
3. Consider what is newly possible, whether in technology or in knowledge.
4. Generate 3 alternatives.
5. Decide whether to troubleshoot more or to pursue an alternative.